A lawyer taking her first deposition plans to begin with "Tell me about your time at the company," and her supervisor asks whether that opening will pin anything down.

The outline template in the `/deposition-prep` skill, part of the litigation-legal plugin in Anthropic's claude-for-legal GitHub repository, handles the opening differently. Section I reads:

```markdown
## I. Background

[Questions — closed, one fact each. Lock in the uncontroversial stuff.]
```

Each background question in the template is closed rather than an invitation to narrate, and each covers a single fact. The skill's background topics are the witness's role, tenure and responsibilities, the reporting structure, and how the witness interacted with the key players. Background always comes first, because the aim is to lock in uncontroversial facts before the witness becomes defensive.